Before a launch week, a freelance Android and iOS developer, Amara, writes down the chores ahead of her: add the client's new app to the build service, start builds and watch them, tidy up stored outputs, and finally get the release into both stores. She would like to check which of these she could do through conversation with an AI assistant.

The Bitrise MCP Server, offered as the Bitrise MCP plugin in the Claude marketplace, covers each item for apps on the Bitrise platform. Its listing names five areas of work. Users can register and configure apps, trigger and monitor builds, manage artifacts and caches, orchestrate pipelines, and ship releases to the App Store and Google Play. Amara's first chore matches registering and configuring, her second matches triggering and monitoring, her third matches artifact and cache management, and her last matches shipping to the two stores.